`--parent-proxy <url>` is a flag of `srt-proxy`, the standalone HTTP proxy in Anthropic's Sandbox Runtime (srt). It routes every allowed request through the named `http://` or `https://` proxy and sends none directly. Its companion, `--parent-proxy-token-file <path>`, names a regular file that holds a bearer token for the parent. When a token file is used, the parent proxy must be `https://` or on loopback.

```sh
srt-proxy --lifeline-fd 3 --listen-fd 4 --decider-fd 5 --ca-fd 6 \
  --parent-proxy <url> --parent-proxy-token-file <path>
```